**What Claude can and cannot do through Breezing: a comparison**

The Breezing connector links Claude to Breezing, a crypto accounting product. Its Claude marketplace listing draws a line between bookkeeping actions, which the connector supports, and two kinds of action that it never performs.

| Request | Available through the connector? |
|---|---|
| Categorize transactions by assigning accounts from the user's chart of accounts | Yes |
| Create and apply rules for recurring patterns | Yes |
| Group trades and internal transfers | Yes |
| Lock closed periods | Yes |
| Start balance and net gain or loss calculations | Yes |
| Generate token and account reports | Yes |
| Trigger the sync to the accounting platform | Yes |
| Move funds | No |
| Delete records | No |

The two exclusions have different explanations. Moving funds is outside what Breezing itself can do. It reads blockchain and exchange data through public addresses and read-only exchange keys, and it lacks any ability to sign transactions or transfer assets. Grouping an internal transfer is thus an accounting action on recorded transactions, and no assets change hands when Claude performs it.

Deletion is a matter of where the action is kept. The connector never deletes records, and destructive actions stay in the Breezing dashboard. A bookkeeper can ask Claude to assign a ledger account to a transaction, apply a rule or lock a finished period, but destructive work has to be done in the dashboard.